**Which extra images do I build if we use both gateway egress and file copying?**

*Running self-hosted Claude Managed Agents on Kubernetes. We have the egress gateway turned on, and we move files in and out of sandboxes through the Files API. What belongs on the build list for a new release?*

Two images join the list, at every upgrade.

The first is the egress gateway's image. Build it and push it with the same tag as the new release's other images.

The second is `cma-filesync`, which is needed because you copy files in and out of sandboxes with the Files API. Build it from the new archive and push it. Sandbox pods can't start without that image.

Do both while the old release is still running, which is the default timing for this kind of upgrade work.